Marisol runs sales operations at a furniture distributor. Her team already works in Claude every day, and she wants it to answer questions from company data. Her worry is that her director will not accept a number that nobody can verify or reproduce next month.

Prophecy DataGPT is a plugin in the Claude marketplace that is aimed at this gap. Prophecy describes it as "Governed data work for business teams, right in Claude." Its pitch pairs the user's business context with Prophecy's governed data work and promises answers that can be checked and rerun inside Claude. The division of labor is that Marisol knows which accounts matter and what "on track" means, while DataGPT does the data work behind the answer. To try it, she opens the Prophecy DataGPT listing on claude.com and selects "Add to Claude."